Anthropic's prompt engineering guide for Claude assumes that three things exist before any work on the prompt starts. The first is a clear definition of the success criteria for the use case. The second is some way to test empirically against those criteria. The third is a first draft prompt that the developer wants to improve. The guide's advice builds on all three being in place.